**Q: Per-protocol just means they showed up for every dose, right?**

Not in the clinical-trial-protocol skill from Anthropic's anthropics/healthcare repository. Its Per-Protocol (PP) population consists of participants who completed the study per protocol without major protocol deviations, and membership has three conditions. They received a set share of planned intervention doses, with at least 80% given as an example, so perfect dosing is not required. They completed all required efficacy assessments. They had no major protocol deviations affecting efficacy, and the protocol must specify what counts as major.

The skill uses PP for supportive efficacy analysis, where it estimates the treatment effect under ideal adherence.